**Adding sales tax through a Claude plugin**

For adding sales tax in accounting work done through Claude, one marketplace plugin lists four tools. The tool whose name points to a document item is `add_document_item_salestax`, and the ones whose names point to entities are `add_entity_salestax`, `add_entity_salestaxes` and `add_salestax_to_entities`. In each identifier the term is written as a single word, `salestax` or `salestaxes`. These tools belong to stub, the accounting plugin listed in the Claude marketplace on claude.com.